**Q: We've hooked Claude for Work up to Google Drive and a couple of MCP servers, one remote and one running locally. If a teammate gives a thumbs up on a chat, does all the material from those go to Anthropic with the feedback?**

Not as raw connector content. In Anthropic's commercial products, feedback data from the thumbs up/down button does not include raw content from connectors, such as Google Drive. Remote and local MCP servers count as connectors here, so both of yours are covered.

There is one exception to tell your teammates about. Data may be included in the feedback if it was directly copied into the conversation with Claude. For example, a paragraph pasted from a Google Drive document into the chat is part of the conversation, and Anthropic stores the entire related conversation when someone submits feedback.